New content keeps going into a Claude-powered app, yet one feature's score on the fixed eval sits exactly where it was. During eval hill-climbing (the run, read failures, change, re-run loop), the grader deserves suspicion in that situation. A reference answer that is out of date, or a rubric slightly mistaken about that single feature, produces this kind of flat line and not a suspicious jump. The pattern is called mid-run grader drift.